**Total beginner question: I have an empty folder and want Ruby to talk to Claude. Which commands get me from nothing to a running script?**

Use Bundler to add the Anthropic Ruby SDK, which is published as the `anthropic` gem. From inside the folder, initialize the project and add the gem:

```bash
bundle init
bundle add anthropic
```

Next, create `quickstart.rb` and load the library on its first line:

```ruby
require "anthropic"

client = Anthropic::Client.new
```

Once your request code is in the file, start it through Bundler:

```bash
bundle exec ruby quickstart.rb
```

You also need credentials. Signing in with `ant auth login` or exporting `ANTHROPIC_API_KEY` both work, and the SDK uses them automatically.